Public tide tables load fine for a marina-booking company's agent, but a request to an in-house server on a private address goes nowhere. The developer suspects a broken cluster.

The cluster is behaving as designed. With Anthropic's `cma-sandboxes` Helm chart, which runs one Claude Managed Agents (beta) sandbox per session on Kubernetes, the default network policies allow the public IPv4 internet. They block private address ranges, the cloud metadata server, and any addresses in `egress.clusterCIDRs`:

```yaml
egress:
  clusterCIDRs:
    - 203.0.113.10/32     # your cluster's Kubernetes API endpoint
```

That list is for other addresses that sandboxes must not reach. On clusters other than Google Kubernetes Engine (GKE), and on GKE without Dataplane V2, this default is the only mode. The policies also leave out the ports that the cluster's own nodes listen on.